**The "Plugins changed" message in Claude Code**

```text
Plugins changed. Run /reload-plugins to activate.
```

This message can appear in an interactive Claude Code session when Claude Code syncs a plugin that was added or removed on your claude.ai account. You have two ways to respond. Running `/reload-plugins` in that session loads the change, and leaving it means the change loads the next time you start Claude Code. Synced plugins appear in terminal sessions on v2.1.273 or later.